About 1,000 lines or 100,000 characters is the size at which Claude Code stops turning issue mentions into links. In an interactive session, a reply that goes past either figure shows `owner/repo#123` as ordinary, unclickable text wherever it appears. So a very long answer with no clickable issues has likely exceeded the length limit on Claude Code's issue reference links.